**Q: parallel-subagent can't open my files, right? It only runs commands?**

Right. In the Parallel plugin listed in the Claude marketplace, `parallel-subagent` is described in two short sentences: "Runs parallel-cli commands and returns output. Cannot read files." Here `parallel-cli` refers to the Parallel CLI, Parallel's command-line tool.

Its role is therefore to execute those commands and pass back what they produce, and reading a file falls outside what it can do. The subagent is listed alongside the plugin's skills, one of which, `parallel-cli-setup`, installs or upgrades the Parallel CLI, authenticates, and checks the account balance.